Next year's maintenance calendar for a subtitle-translation service needs one entry per Claude model it uses on Azure, marking when each must be replaced. The engineer filling it in assumes Anthropic's published dates cover only the direct API.

They cover more than that. The dates on Anthropic's Model deprecations page apply to Claude in Microsoft Foundry as well, and that page defines lifecycle terms such as Deprecated and Retired. One exception exists: where Foundry has its own date for a model, the Deprecation history gives that date.

For each model, the engineer reads the date on the Model deprecations page, then checks the Deprecation history for a Foundry-specific date and records that one if it appears. Claude Opus 4.5 (`claude-opus-4-5`) is already marked deprecated on Foundry, so any deployment of it deserves the first lookup.